An exact comparison on a tool call's string parameter can miss when the value ends in a newline, so code leaving Claude Haiku 3 or Claude Haiku 3.5 for Claude Haiku 5.5 has to tolerate trailing newlines. Its prompts call for a review as well. Finally, the logic that inspects why a Messages API response stopped needs cases for two values: `model_context_window_exceeded` and `refusal`.